A paralegal inherits a folder holding a services agreement, three amendments and an addendum, and notices that the vendor's name looks slightly different on the latest one. He needs to know whether a review will catch that. Step 2 of the amendment-history skill in the commercial-legal plugin (Anthropic's claude-for-legal repository), called "Read and index", covers it. Claude is told to read each document in chronological order and pull four things from each: the document type (base agreement, amendment number, addendum and so on), the execution date, the parties, and a list of provisions explicitly modified, added or deleted. For the parties, the skill tells Claude to confirm that they match across documents and to flag it when a new party was added or a party name changed. The paralegal's altered vendor name is a case that this check is meant to flag.